**Is a brand-new Google Cloud project the only way to exclude traffic from ZDR? We haven't accepted anything yet.**

Since you haven't accepted the Platform Zero Data Retention terms, you have a second option on Claude Models on Google Cloud (Google managed). Ask your Anthropic account team to keep zero data retention (ZDR) off a project that is already linked to your company and that carries the requests that shouldn't get ZDR.

Two conditions come with it. The exclusion applies to the project as a whole, so the entire project has to meet the 30-day data retention requirement of the models it uses. And you must hold off on accepting the terms until the account team confirms. This option is for the period before acceptance; the other route is a new project kept free of ZDR.